The file-only setting `mcp.private_hostnames` draws its values from `mcp.allowed_hostnames`, the list of MCP servers that a self-hosted Claude Managed Agents server can connect to. It marks the hostnames on that list that can resolve to a private address. There is no default and no environment variable. Write it in the YAML settings file, which is `compose.config.yaml` for Docker Compose or the Helm chart's `server.config` value for Kubernetes.